An agent run by another company does not get folded in the support-desk example of anthropics/single-agent-loop-kit. There, the insurer operates its own agent and requires that the claim record be the customer's own conversation with that agent. The as-tool run's `PLAN.md`, audited 2026-10-09, accordingly leaves `handoff_to_claims` and `ClaimsSession` in place and treats `claims.md`, which belongs to Harbor Mutual, as a prompt the team does not edit. The verdict it recorded for claims was `keep`.